**Validation error about `allowed_callers` after switching models**

My Claude API request with `web_fetch_20260209` worked, then I pointed it at another Claude model and got a validation error telling me to set `allowed_callers`. I never needed that field before. Why now?

**Answer:** Check whether the new model supports programmatic tool calling, where tools are called from code in a code execution container. The `_20260209` versions of web search and web fetch default to the code execution caller only. On models without programmatic tool calling, these versions require `allowed_callers: ["direct"]`, and the API returns that validation error when it's missing. Add the field so Claude calls the tool directly:

```json
{
  "type": "web_fetch_20260209",
  "name": "web_fetch",
  "allowed_callers": ["direct"]
}
```